# Design Review: Tools for a Claude Video Agent

**Proposal under review.** A developer building a social media video agent on Claude suggests one tool for each anticipated request: a tool that makes a Python tutorial video, another that makes a product video, and another that makes a narrated slideshow.

**Finding.** Each proposed tool solves one specific problem. Claude Academy's course on Claude with Google Cloud's Vertex AI recommends the opposite for agents, which are given a goal and choose their own tool calls. Tools should be reasonably abstract rather than hyper-specialized, so that Claude can combine them creatively.

**Precedent.** Claude Code, as the course describes it, has no specialized tools such as "Refactor", "Run Tests", "Install Dependencies" or "Create Migration". It gets those jobs done by combining basic, generic tools.

**Recommended replacement.** The course's own example for this kind of agent uses four tools:

| Tool | Role |
|---|---|
| `generate_image` | Creates images from text prompts |
| `text_to_speech` | Converts text to audio |
| `bash` | Gives access to FFMPEG, which stitches images and sound into video |
| `post_media` | Publishes content to social media |

**Test for any tool added later.** Ask two questions. Is the tool general enough to be useful in multiple contexts? Is it specific enough to accomplish meaningful work when combined with other tools? A tool should pass both. The proposed Python tutorial tool fails the first question, since it serves one topic, while `generate_image` applies to a video on any subject and supplies material that `bash` can assemble.